**Q: The repo's `.claude/settings.json` says `acceptEdits`, but the session I dispatched there started in plan mode. Bug?**

That's intended if you opened Claude Code's agent view (research preview) with `←` from a plan-mode session. In that situation, Claude Code refuses a `defaultMode` from the project's `.claude/settings.json` or `.claude/settings.local.json` when it is more permissive than the mode of the session you came from. Since `acceptEdits` is more permissive than plan, the new session starts in plan mode.

Moving the setting to your user file, `~/.claude/settings.json`, changes the outcome:

```json
{
  "permissions": {
    "defaultMode": "acceptEdits"
  }
}
```

With `defaultMode` set there, the same dispatch from a plan-mode session starts the new background session in `acceptEdits` mode.